**Comparing three tool groups in the Monte Carlo MCP server**

The Monte Carlo MCP server connects Claude to Monte Carlo's data & AI observability platform through named tools. Three groups of these tools differ in their subject and in how many of their names begin with `create`.

| Group | Tools named `search` or `get…` | Tools named `create…` |
|---|---|---|
| Search, tables and queries | `search`, `getTable`, `getQueriesForTable`, `getQueryData` | none |
| Monitors and audiences | `getMonitors`, `getAudiences` | `createValidationMonitorMac`, `createMetricMonitorMac`, `createComparisonMonitorMac`, `createCustomSqlMonitorMac` |
| Use cases and dashboards | `getUseCases`, `getUseCaseTableSummary`, `getUseCaseTables` | `createCustomDashboardWidget` |

Searching and looking at tables and queries takes four tools, and none of them carries a `create` name. `search` stands alone with a one-word name, `getTable` refers to a table, and `getQueriesForTable` and `getQueryData` both refer to queries.

Monitors lean the other way. Four of the six tools in that row create a monitor, one for each kind in the names: validation, metric, comparison and custom SQL. All four names end in `MonitorMac`, while `getMonitors` and `getAudiences` do not.

The third row falls between the others. Its three use-case tools all start with `getUseCase`, and two of them, `getUseCaseTableSummary` and `getUseCaseTables`, also mention tables. The row's single `create` tool, `createCustomDashboardWidget`, is named for a custom dashboard widget rather than a monitor.